**Our team is new to Claude and planning a few projects, one of them a Mac app. What sign-in methods should we be comparing?**

Claude Platform's authentication options include these four: CLI sign-in, Workload Identity Federation, App Attest, and API keys.

For the Mac app, look at App Attest, which authenticates iOS and macOS apps that call the Claude API directly from the device at `api.anthropic.com`. Each installation proves that it is a genuine, unmodified build and receives a workspace-scoped token that expires after 1 hour and can only send messages and count tokens. The token identifies the app, not the user. App Attest runs through the beta Claude for Foundation Models Swift package (OS 27 betas) and needs a physical device with a Secure Enclave, so use an API key in the Simulator.